**Q: I remember the Study Rationale in Anthropic's clinical-trial-protocol skill being just a few paragraphs that start with the clinical problem and end with the study's impact. Have I got that right?**

Yes. In the clinical-trial-protocol skill of Anthropic's healthcare plugin (repository anthropics/healthcare), Section 2.1, Study Rationale, is written as 2-4 paragraphs with a target of 50 lines. The skill gives Claude four topics in this order:

1. Clinical Problem (15 lines)
2. Evidence Gap (15 lines)
3. Why This Study Now (15 lines)
4. Study Impact (10 lines)

The argument therefore moves from the disease and its current treatment to what remains unknown. It then explains why the study is timely and closes with what the results will contribute.